`remote_sessions_not_enabled` is an error code that the Claude Tag API (beta, Claude Enterprise organizations only) can return with `403` on a request that adds to a Bundle. It concerns organizations that are not enabled to run Claude's sessions in the cloud. This restriction covers additions of repositories, plugins, credentials, or domain entries, and it allows requests that only remove.